When one issue shows up across multiple launches, Anthropic's product-legal plugin treats it as systemic and worth noting. Such common patterns are one of four things Claude is instructed to pull from counsel's past launch reviews. The others are the categories counsel really checks (formal framework or not), a per-launch record of what was raised, blocked and waved through, and the format of the reviews, including their length, tone and structure as memo, ticket comment or checklist. The instruction appears in Part 4 of `cold-start-interview` in the claude-for-legal repository.